# Code review: a spend limit report in Python

This function reads the Claude API's beta List Spend Limits endpoint with the Python `requests` library, for an organization billed in USD. The `headers` argument holds the credentials and the required `anthropic-beta: spend-limit-reads-2026-09-26` header.

```python
import requests

URL = "https://api.anthropic.com/v1/organizations/spend_limits"

def report(headers):
    body = requests.get(URL, headers=headers).json()
    for item in body["data"]:
        print(item["id"], "$" + item["amount"])
```

**Only the first page is read.** The `limit` parameter defaults to 20 limits per page and accepts 1 to 1000. The function ignores `next_page`, the opaque cursor (a string or null) that goes into the `page` parameter.

**The unit is wrong.** `amount` is an integer decimal string in the minor unit of `currency`, the ISO 4217 billing currency code. In USD that means cents, so "50000" should print as $500.00.

**`null` crashes it.** A `null` amount says that this scope has no numeric cap configured. The effective report shows whether a limit applies.

**`is_enabled` is ignored.** This read-only flag is `false` on the `organization` limit when extra usage is switched off. The `amount` is kept and applies again once extra usage is back on. Other limits always report `true`.

```python
def report(headers):
    params = {"limit": 1000}
    while True:
        body = requests.get(URL, headers=headers, params=params).json()
        for item in body["data"]:
            amount = item["amount"]
            shown = "no cap at this scope" if amount is None else f"${int(amount) / 100:.2f}"
            note = "" if item["is_enabled"] else "(extra usage off)"
            print(item["id"], shown, note)
        if body["next_page"] is None:
            break
        params["page"] = body["next_page"]
```